`max_tokens` is invisible to Claude. The model never sees this Claude API request value, so it cannot plan a response to fit, and the parameter serves only as a backstop. Reaching the cap cuts the response off mid-thought, and the response reports:

```
stop_reason: "max_tokens"
```

Count such a response as a failed attempt, and do not retry it at the same cap.